A team runs a hosted translation service for online shops. Every call to Claude leaves from the team's own servers, with no agent sandboxes and no copies deployed elsewhere. An engineer has started sketching a store of per-shop tokens with a renewal job and wonders whether the work is needed.

It isn't. In Linked billing, part of the Claude Platform OAuth beta, each linked customer has an OAuth access token that can bill only that customer. Those tokens are meant for code you don't fully control, such as an agent's sandbox or a single-tenant deployment, where they limit what a bug or leak can charge. When every request that bills a customer comes from your own back end, you don't need them. The translation team bills each shop as its operator service account and drops the plan to call Claude with per-customer tokens.